**Q: Self-hosted runner registers under the machine's hostname. Can I rename it?**

Yes, from Claude Code 2.1.248 onward. That release, dated August 27, 2026, added the `--client-label <label>` option to `claude self-hosted-runner`. The option overrides the label that the runner registers with, and the hostname is only the default when you supply nothing.

```bash
claude self-hosted-runner --client-label build-box-1
```

The same release added an environment variable for the same purpose, `SELF_HOSTED_RUNNER_CLIENT_LABEL`:

```bash
SELF_HOSTED_RUNNER_CLIENT_LABEL=build-box-1 claude self-hosted-runner
```

In both examples `build-box-1` is a placeholder for whatever label you want. Either method is enough on its own, and leaving both unset gives you the hostname again.